Sam manages AWS for an online bookstore whose resources sit in `us-west-2`. After Claude's first successful request, he searches that region's logs for a record of the login and finds nothing. Later, in another view, he sees two records for what looked like one login.

Both observations fit how a Claude Tag AWS role connection signs in. In CloudTrail, the sign-in appears as an `AssumeRoleWithWebIdentity` event on the role, with an identity provider that names `identity.anthropic.com/agents`. Sam needs to look in the US East (N. Virginia) region or in a multi-region trail, and allow a few minutes for the event to appear.

Claude signs in at that region's Security Token Service endpoint, `sts.us-east-1.amazonaws.com`. If it refuses the sign-in or doesn't respond, Claude can try again at the global endpoint, `sts.amazonaws.com`, which is why one sign-in can appear as two events.